A university IT group runs a Claude Enterprise MCP tunnel on Kubernetes with Helm, giving Claude access to a course catalog. The server certificate, issued by the tunnel's setup component, didn't renew, and the group wants to renew it now without waiting for the daily run.

On Helm, a one-off Job created from the `mcp-tunnel-cert-renew` CronJob does this. If the last setup run failed, setup has to be run again first. Then:

```bash
kubectl -n mcp-tunnel create job renew-now --from=cronjob/mcp-tunnel-cert-renew
kubectl -n mcp-tunnel wait --for=condition=complete job/renew-now --timeout=120s
kubectl -n mcp-tunnel logs job/renew-now
kubectl -n mcp-tunnel delete job renew-now
```

The commands create the Job, wait up to 120 seconds for it to complete, print its log and remove it. A successful run logs `certificate renewal completed successfully`. Installs with another install name substitute it for `mcp-tunnel`.